Short questions in a chemistry homework helper go to `claude-haiku-5-5`, and longer ones go to `claude-opus-5-6`, with a small routing function deciding per message. Students share the same long textbook excerpt across a whole session, yet the excerpt is often not read from the cache.

Claude's prompt cache is per-model, so a switch of `model` mid-conversation breaks reuse. Cache diagnostics confirms this on the Claude API. Send `diagnostics` with `previous_message_id` set to the last response's `id`, and the response's `diagnostics.cache_miss_reason.type` comes back as `model_changed` on turns where the router picked a different model than before. A/B tests and fallbacks produce the same result when they select another model.

The remedy is to hold one model constant within a cached conversation. For the homework helper, that means running the router once when a session starts and reusing its choice for every turn.